Priya maintains an internal writing tool whose settings page has a dropdown of Claude model names. The names are hard-coded in a Python list, and she edits that list by hand whenever it goes stale.

The Models resource of the Anthropic Python SDK can feed the dropdown instead. `client.models.list(**params)` calls `GET /v1/models` and returns `SyncPage[ModelInfo]`, a page of model records. When she needs a single record, such as the model a user saved earlier, `client.models.retrieve(model_id)` calls `GET /v1/models/{model_id}` and returns one `ModelInfo`.

```python
page = client.models.list(**params)      # SyncPage[ModelInfo]
info = client.models.retrieve(model_id)  # ModelInfo
```

Here `client` is the SDK's client object and `model_id` is the ID of the model to look up. Since both methods deal in `ModelInfo`, one display function in her tool can serve the dropdown and the detail view.